**`/rate-limit-options` can open without being typed**

The `/rate-limit-options` menu in Claude Code lists ways to keep working once a claude.ai usage limit blocks a request, such as adding usage credits or upgrading your plan. Typing the command is not the only way to see it. Claude Code can open the menu on its own when you hit a limit at your own terminal. The command requires a claude.ai subscription.